Kenji runs operations for a small software studio and has been asked for an inventory of its Claude Tag Bundles, including when each was made and when it last changed. Before designing the columns, he needs to know which fields Terraform can give him.

In the Anthropic Terraform provider (public beta), the `anthropic_beta_claude_tag_bundles` data source returns an `items` list. Each entry has six read-only attributes, all of type String:

- `id`
- `display_name`
- `description`
- `instructions`
- `created_at`
- `updated_at`

The last two cover his date columns. `created_at` is the time the Bundle was created, and `updated_at` is the time of the last change to the Bundle. Both arrive as strings like the other four. Because all six are read-only, Kenji can report the values from this data source but cannot set them there.